`inline_agents`, under `subagents` in a `multiagent_20261001` block, is on by default in Claude Managed Agents (beta). While on, it lets the coordinator delegate to agents it defines itself in addition to those listed in its roster. Such agents run on the coordinator's model and hold all of its tools. When the roster exists to pin cheaper workers or narrow tool sets, turn the setting off, as this Python fragment does:

```python
"subagents": {
    "type": "enabled",
    "predefined_agents": [reviewer.id],
    "inline_agents": {"type": "disabled"},
},
```